Source 9 in the Claude for Financial Advisors pre-meeting template is the research platform, and the template says what to do when it was not read. The research block is omitted, and nothing about research is written anywhere in the document. A topic the advisor named becomes an ordinary talking point drawn from the household's own sources. No line states that research is missing, and no action item asks anyone to find, source or add research.